**Q: Changing models in Claude Code gets refused with `so organization-managed PreModelSwitch hooks could not be checked`. Will updating fix everything?**

Updating fixes the refusal but not a broken plugin. Versions of Claude Code before v2.1.323 block a model switch when they can't determine which PreModelSwitch hooks (hooks that approve or refuse model switches) your organization's managed plugins deliver. The words just before that phrase name what failed. Updating Claude Code stops the refusal. Getting a failed plugin's hooks to actually run takes a further step: fix the plugin, or ask your admin to. For more detail, start Claude Code from your shell with debugging on:

```bash
claude --debug
```

Then switch models and read the debug log.